**Now that my MCP tool returns `structuredContent`, can I stop filling in `content`? Sending the data twice feels redundant.**

Keep sending it. For backwards compatibility, the Model Context Protocol (MCP) specification version 2026-07-28 says a tool that returns structured content SHOULD also return the serialized JSON in a TextContent block, which is an item of type `text` in the `content` field. In practice you serialize the same value to a string and include both forms in the result:

```json
{
  "resultType": "complete",
  "content": [
    {
      "type": "text",
      "text": "{\"temperature\": 22.5, \"conditions\": \"Partly cloudy\", \"humidity\": 65}"
    }
  ],
  "structuredContent": {
    "temperature": 22.5,
    "conditions": "Partly cloudy",
    "humidity": 65
  }
}
```

The rule is worded as a SHOULD rather than a MUST.